# Practice problems: reviewing a pilot eval run

Each problem concerns an eval of a Claude app built with the claude-api skill's build-eval workflow. A pilot is the first trial run, covering the full set when that is cheap and a handful of inputs when it is not.

**Problem 1.** The pilot prints a good score, but `usage` on the written row is zero. Should the full run start?

*Answer.* No. The row matters more than the printed number. A zero there will repeat on every case and usually cannot be reconstructed afterward. Repair the runner until a single row has a non-trivial `model`, `usage`, trace file and each guardrail field that the user chose.

**Problem 2.** Each case reads a PDF. Where is that PDF recorded?

*Answer.* On the case's `results.jsonl` row, because it is an input artifact:

```json
"attachments": [{"kind":"pdf","ref":"baseline/inputs/case_3.pdf","alt":"source doc"}]
```

The full report viewer renders it above the first user turn.

**Problem 3.** The machine has neither `node` nor `bun`, so no report builder can run. What is delivered?

*Answer.* A markdown table derived from `results.jsonl`, together with the trace file paths. Its columns are case, split and the per-variant mean of the primary metric, taken over status-ok repetitions, matching what `trajectory/scores.tsv` would contain. Hand-rolled HTML remains ruled out.

**Problem 4.** On another machine the lite report builds correctly, and the user asks for a dashboard. Can the dashboard replace `report.html`?

*Answer.* No. It is built as an extra page next to the deliverable, according to "Pages beyond `report.html`" in the skill's `shared/evals/report/SCHEMA.md`. The same applies to a requested chart or on-page diff. Had the user not asked, no such page would be offered.